**Q: Am I right that the Aikido Security plugin for Claude Code is meant to catch problems while I'm still working, before the code goes out?**

Yes. According to its listing in the Claude plugin marketplace, Aikido Security scans your files in real time, using the Aikido MCP (Model Context Protocol) server, and guides Claude to fix issues before they ship. That description has two halves: the Aikido MCP server powers the scanning, and the plugin steers Claude toward fixing what turns up. The issues in question are SAST (static application security testing) vulnerabilities, exposed secrets and Infrastructure-as-Code misconfigurations in code you write or modify.